Someone who only wants to read about building a knowledge wiki on Claude Managed Agents does not have to execute any code, because the recorded run's real output is saved in each notebook cell. Running it from top to bottom also compares what ran with the platform's records and works out the cost of a question both with and without the wiki. For keeping the wiki up to date from agents' transcripts, it refers readers to the dreaming cookbook. The file is `distill_documents_into_knowledge_wiki.ipynb`, part of the knowledge-wiki quickstart in anthropics/claude-quickstarts.